**Skill (Claude Code)**

A skill in Claude Code is a file named `SKILL.md` that holds instructions. Once you create the file, Claude adds it to its toolkit, which extends what Claude can do. A skill can be put to work in two ways. Claude uses it when it is relevant to the task at hand, or you invoke it directly by typing a slash followed by its name, in the form `/skill-name`.